**`CLAUDE_CODE_EXPERIMENTAL_CODE_MODE`: removing it or setting `0`**

`CLAUDE_CODE_EXPERIMENTAL_CODE_MODE` controls Code Mode, the experimental Claude Code feature in which Claude writes JavaScript to make tool calls, and it offers two ways to turn the feature off. The first is removal: delete the variable from your shell, from `~/.claude/settings.json`, and from any `--settings` file, then start a new session. The second is to keep the variable and change its value to `0` in any of those places. A `0` in one place keeps Code Mode off even if another place sets `1`.